**Q: I'm new to calling Jira Cloud from scripts. What does the Jira plugin in Anthropic's claude-tag-plugins repository say each request needs?**

The plugin's `jira-api` skill, in the GitHub repository anthropics/claude-tag-plugins, includes an endpoint reference for the Jira Cloud REST API. It sends every request to `${JIRA_BASE}`, which stands for your site URL, such as `https://your-domain.atlassian.net`. The headers are these:

```
Authorization: Basic <base64(email:api_token)>
Accept: application/json
Content-Type: application/json
```

Authentication is Basic auth, built from your email and an API token encoded in base64. You don't have to encode the value yourself, because `curl -u` builds that header. `Content-Type: application/json` belongs on any request that carries a body.

```bash
curl -u "email:api_token" -H "Accept: application/json" \
  "${JIRA_BASE}/rest/api/3/myself"
```